**Adverse event (AE) as defined in the clinical-trial-protocol skill**

For protocol subsection 8.3.1, the clinical-trial-protocol skill in Anthropic's healthcare plugin uses the ICH-GCP definition of an adverse event: "Any untoward medical occurrence in a participant administered a pharmaceutical product or medical device, whether or not related to treatment." The definition includes unfavorable signs, symptoms or disease temporally associated with use of the intervention. The skill adds that the worsening of a pre-existing condition counts as an AE.